**Q: I added our team's connectors as an admin, so they're tied to my account, right? And my own claude.ai connectors just work in any Slack channel?**

Neither is correct for Claude Tag. The connectors an admin adds, each a credential for one of your tools, belong to the agent identity, meaning Claude's own identity in your organization. They don't belong to you or to any other person.

Your personal claude.ai connectors are a separate thing, and they apply in one-to-one DMs with Claude. In a Slack channel, Claude can also use a member's own connectors, with two conditions: it uses them for that member's own tasks, and it does so only after the member allows it.